The Customer.io connector for Claude exposes nine tools, each with a name beginning `cio_`. In alphabetical order they are `cio_auth_status`, `cio_delete_api`, `cio_feedback`, `cio_prime`, `cio_read_api`, `cio_schema`, `cio_skills_list`, `cio_skills_read`, and `cio_write_api`. The connector is listed in the Claude marketplace, and it connects Claude to a user's Customer.io accounts and workspaces through OAuth.